Removing the 5-hour usage limit is possible on only one of Claude's individual plans, and only for verified accounts: that plan is Ultra, which still has a weekly limit of 10x. Max sits at 5x on both the 5-hour and the weekly limit, Pro at 1x on both, and Free is marked "Limited" on both. Three things determine how quickly someone hits either limit, according to Claude's pricing page: the choice of model, chat length and file size.